Skipped work stays skipped when a cron-driven agent job in Claude Managed Agents (beta header `managed-agents-2026-04-01`) returns from a pause. Take a scheduled deployment that builds a report every Monday and is paused across two Mondays. Once it resumes, the platform creates no sessions for those two dates, and the first new scheduled session comes on the following Monday. The resuming operation is unpause, called as `client.beta.deployments.unpause(id)` in the Python SDK or `POST /v1/deployments/{deployment_id}/unpause` over HTTP.